**Our firewall already allows the MCP server's hostname, so the network can't be why Claude Desktop won't connect, right?**

It still can be. Allowing the host isn't always enough, because a firewall or secure web gateway can recognize Claude Desktop's connection to a managed MCP server as Model Context Protocol (MCP) traffic and block it on that basis, even with the host allowed. The telltale sign is a connection error with no sign-in window, together with an HTML block page from your network in `main.log` on the user's device. Ask the network team specifically to allow MCP traffic to the server's host, give them the block page, and have the user sign in again afterward.